**`cc_entrypoint` in `metadata.user_id`**

`cc_entrypoint` is a key that Claude Code v2.1.346 or later can add to the JSON string in `metadata.user_id` on requests that go through an LLM gateway. It holds the client name from the system prompt attribution block, such as `cli` or `sdk-ts`. Requests succeed without it. A gateway that forwards `metadata.user_id` unchanged passes the name to the upstream. The key is omitted, together with the attribution block, when Claude Code runs with this setting:

```bash
export CLAUDE_CODE_ATTRIBUTION_HEADER=0
```